Sales is a plugin listed in the Claude marketplace at claude.com/marketplace/plugins/sales, where an "Add to Claude" button appears with its description. The listing names five areas of sales work that the plugin helps with: prospecting, outreach, pipeline management, call preparation and deal strategy. Commands such as `/call-summary`, `/forecast` and `/pipeline-review` are part of it, along with skills that activate automatically when they are relevant.